The review flag on a resolved row 10 placeholder is the default in the Compliance API's daily Security posture check. That placeholder stands in for an activity missing behind an attestation, and it resolves when two runs in a row do not show the attestation. Three exceptions remove the flag. A newer stored activity for the control explains the disappearance, an unresolved row 10 mismatch for the control explains it, or both runs show the `status` `descriptive`.